**Q: Is Anthropic's reasoning for releasing Claude Opus 5.6 written down anywhere? I'd like the evaluation results, not a feature list.**

Yes, in the model's system card. Anthropic's system card for Claude Opus 5.6 records two things: the safety evaluations of the model and the decisions made about deploying it. It is published on anthropic.com at this address:

https://www.anthropic.com/document/claude-opus-5-6-sonnet-5-6-system-card

The URL carries the names of both Opus 5.6 and Sonnet 5.6, and it is the correct link for Claude Opus 5.6 (`claude-opus-5-6`). The launch post at https://www.anthropic.com/claude-opus-5-6-and-sonnet-5-6 has a similar address but is a separate document that announces the model. For safety evaluations and deployment decisions, open the system card.